**Q: Is this a bug? Claude Code's plugin loaded event says `plugin.name` is "third-party", and nobody here has a plugin called that.**

It isn't a bug. In Claude Code's OpenTelemetry plugin loaded event, only plugins and marketplaces in the official tier are reported under their real names by default. For the community and third-party marketplace tiers, both `plugin.name` and `marketplace.name` hold the literal string `third-party`. That includes community-tier plugins, so the string doesn't mean the plugin belongs to the third-party tier specifically.

To have the loaded event carry the real names for those tiers, set:

```bash
OTEL_LOG_TOOL_DETAILS=1
```

This applies when your organization exports Claude Code's OpenTelemetry events to its own backend.